A youth football coach has filmed Saturday's match himself and wants an edited video to send to the parents. He wonders what he will actually get back if he asks Claude, with an editing plugin added, to produce it.

The Video Editor AI plugin in the Claude marketplace includes two skills, library-video-edit and library-video-edit-megascenes, which are instructions that tell Claude when and how to handle a task. The listing gives both the same description: "Use when the person wants an edited MP4 from your own video: create the finished file with MegaScenes and give them its file link." The coach's request fits that condition, since the footage is his own and he wants an MP4. Under either skill, Claude is told to create the finished file with MegaScenes and then give him the link to that file.